A brewery's forecasting tool asks Claude to crunch five years of keg orders. On the biggest jobs the reply arrives unfinished, so the developer logs it as a failure and restarts from the original prompt.

Check `stop_reason` before calling it a failure. Agent Skills, the folders of instructions, scripts and resources that Claude runs through the code execution tool, sometimes do work that spans several requests. The Claude Messages API then answers with the stop reason `pause_turn`, meaning it paused a long-running Skill operation.

To continue, send the response back unchanged as the assistant message of a new request. Include the response's container ID too, in the `container` object that lists the Skills. In the Python SDK that value is `response.container.id`. Leave it out and the continuation runs in a new container, losing any order files produced earlier in the turn.